**Reading the fields returned when a memory version is redacted on Amazon Bedrock**

The sample 200 response for redacting a memory version with the beta Claude API on Amazon Bedrock groups naturally by purpose. Three IDs locate the entry: `id`, `memory_id`, and `memory_store_id`. The change is described by `operation` (for example `"created"`), `path` (for example `"/preferences/formatting.md"`), `created_at`, and `created_by`. Content appears under `content`, `content_sha256`, and `content_size_bytes`, and redaction under `redacted_at` and `redacted_by`. An excerpt:

```json
{
  "operation": "created",
  "path": "/preferences/formatting.md",
  "type": "memory_version"
}
```

The `type` value `"memory_version"` marks the object as one entry in a memory's history.